Viktor, a platform engineer, chose a permission mode in settings.json, yet the background sessions he launched from `claude agents` ran in auto mode anyway. He suspected a typo in his file.

The file was fine. Before Claude Code 2.1.143 (May 15, 2026), such sessions had their mode overridden to auto mode. That release made background sessions launched from `claude agents` honor `permissions.defaultMode` from settings.json.

It changed two related behaviors as well. A session started with `claude --bg --dangerously-skip-permissions` kept that flag across retire and wake. And `/bg` or detaching with `←` preserved `--allow-dangerously-skip-permissions`, so the forked worker kept bypass-permissions available in its Shift+Tab cycle.

Viktor should update if `claude --version` shows something older, and remember that a background session started with `--dangerously-skip-permissions` still has it after waking.